At a property management company, Dana has been keeping her maintenance agent's lessons in a spreadsheet: which building has the fussy boiler, which plumber answers on weekends. She wants a proper home for these notes, with a label she can recognise.

Claude Managed Agents has an object for this purpose, the `memory_store`, available through beta endpoints of the Claude API. It is a container for agent memories, it carries a name, and it is scoped to a workspace. Dana therefore needs to keep track of which workspace her store belongs to.

An agent reaches the store once it is attached to a session via `resources[]`, where it appears as a directory that the agent can read and write. Dana can look up the store itself with `GET /v1/memory_stores/{memory_store_id}`, using its `memstore_...` ID.